**Q: My understanding is that a thread listing only gives you an agent ID, and you look up the agent's name and prompt separately. Is that right for Managed Agents on Bedrock?**

The listing gives you more than an ID. In the documented example response of List Session Threads (beta Managed Agents API on Amazon Bedrock), each thread's `agent` field is an object describing the agent. It has an `id` prefixed `agent_`, along with `name`, `description`, `system`, `model`, `tools`, `skills`, `mcp_servers`, `version` and `"type": "agent"`.

The sample agent is named "Researcher" and described as "A focused research subagent." Its `system` value reads "You are a research subagent that gathers and summarises sources for the coordinating agent." Its `version` is 1, and both `skills` and `mcp_servers` are empty arrays.